**Q: Claude Code says "Timed out after 60s waiting for AWS." A timeout is a network error, so why can't I find it listed with those?**

Claude Code's error reference files its AWS timeout messages under authentication and does not list them as network errors. Three messages fall into this group:

```
AWS default-chain credential resolve timed out
Timed out after 60s waiting for AWS
A request to AWS timed out. Check your network and proxy settings, then try again.
```

The third is the easiest to misfile, because its text tells you to check your network and proxy settings before trying again. Follow that advice when you see it, and look the message up among the authentication errors, alongside entries such as `AWS authentication failed`.